`while (true)` is the first line of the function-running loop in a vending-machine restocking planner, which uses `claude-opus-5-6` on the Claude API. The developer wonders what happens when a machine's sensor endpoint stops responding for an hour.

The code reports the failure with a `tool_result` block, the reply to Claude's `tool_use` request, and sets `is_error` to `true`:

```json
{
  "type": "tool_result",
  "tool_use_id": "toolu_01",
  "content": "Timeout: the sensor for machine 14 did not respond",
  "is_error": true
}
```

Two things can follow. Claude can tell the user what happened, for instance that the reading could not be fetched. It can also call the tool again with a new `tool_use` block. Because that second path exists, an unbounded loop could keep running a failing tool. The developer's loop should count the retries and limit how many it allows.